# Exercises: does this continue request succeed?

Each exercise describes a continue request in a Claude Messages API message thread (beta). A thread is a conversation that the server keeps for a short time after a create request, and a continue request sends only new messages. Decide what happens before reading the answer.

**1. The thread was created on `claude-opus-5-6`, and turn four names another model.**
It fails. `model` is fixed for the thread, and the response is a 400 `thread_fingerprint_mismatch` that lists the field. Send the whole conversation in a fresh create request to switch.

**2. Turn two sets `stream` and adds `stop_sequences`.**
It succeeds. Both are free to vary per turn, as are `max_tokens`, `metadata` and `service_tier`. Fields that are neither create-only nor fixed follow the same rule, though `fallbacks` is a special case that the rule does not settle.

**3. An MCP server's authorization token was refreshed, and the request resends `mcp_servers` with the new token.**
It succeeds. `mcp_servers` must stay identical across the thread, but each server's token is exempt.

**4. The developer wants to omit `mcp_servers` because "the thread already has it".**
The premise is wrong. MCP URLs and tokens are never stored in a thread, and neither is the container `id`. Both `mcp_servers` and `container` go on every request that uses them.

**5. Turn six adds one more `anthropic-beta` value.**
It fails with the fingerprint error, because the set of beta values is fixed.

**6. Name the remaining fixed fields.**
They are `tool_choice`, `thinking`, `context_management`, `output_config`, top-level `cache_control`, and the `skills` inside `container`.